**"Auto mode can't check actions in this session"**

**Auto mode can't check actions in this session** is a message in Claude Desktop on third-party (3P) with an LLM gateway. It means that Claude Code's built-in safety check has ended, so Code asks you to approve the actions that the check used to review. No safety check has reviewed these actions, so read each one before you select **Allow once**. Selecting **Deny** ends the turn. In a task, in a scheduled task, and where Auto mode block rules are set, Claude Desktop refuses these actions instead of asking.